**Many tool calls, one final result for Claude**

Some AI agents call tools over and over and then need just a small share of what comes back, with a simple rule being enough to pick that share. Passing every result to Claude in that situation spends tokens on text Claude never needed to read. The alternative is for Claude to write code that makes the tool calls itself and returns one final result, which is all that Claude then sees. This approach is named programmatic tool calling.